An engineer inherits a slide-generation service. Its tool arguments stream in quickly, though no tool definition asks for that. The only clue is a header attached to every request: `fine-grained-tool-streaming-2025-05-14`. The engineer wants to know what happens if it is removed.

That beta header turns on fine-grained tool streaming, the Claude API feature that sends tool input as Claude generates it without buffering or JSON validation. It applies to tools that leave the `eager_input_streaming` field unset. Dropping the header with no other change returns those tools to standard buffered streaming, where each parameter value is buffered and validated before it is streamed.

The per-tool `eager_input_streaming` field replaces the header. To migrate, the engineer sets the field to `true` on each user-defined tool that needs fast delivery, such as the one that writes slide content, keeps streaming enabled on the request, and then removes the header.